**I have a working cURL query that filters Claude costs by a project tag. What's the smallest edit that makes it cover tags on chats instead?**

Change one word: `claude_project` becomes `claude_apps`. In Claude Platform's usage and cost analytics API (beta, header `analytics-usage-cost-2026-08-24`), that swap works for both tag forms:

```
tags[claude_apps][cost_code][]=CC-4410
group_by[]=tags.claude_apps[cost_code]
```

The first line is a filter, and the second is a group-by. Keep cURL's `-g` option so the brackets are sent as written. If you later move to an SDK or the `ant` CLI, the `tags` filter (`--tags` in the CLI, `Tags` in C# and Go) nests keys and values under `claude_apps`, spelled `claudeApps` in Java and PHP and `ClaudeApps` in C# and Go. A filter's keys and values are part of the URL, so they can appear in request logs.